**Moving a Java service from Gradle to Maven. It calls Claude on Amazon Bedrock (`bedrock-runtime`). How do these lines translate?**

```groovy
implementation("com.anthropic:anthropic-java:2.+")
implementation("com.anthropic:anthropic-java-bedrock:2.+")
```

Keep both artifacts and turn `2.+` into the range `[2.0.0,3.0.0)`:

```xml
<dependency>
    <groupId>com.anthropic</groupId>
    <artifactId>anthropic-java</artifactId>
    <version>[2.0.0,3.0.0)</version>
</dependency>
<dependency>
    <groupId>com.anthropic</groupId>
    <artifactId>anthropic-java-bedrock</artifactId>
    <version>[2.0.0,3.0.0)</version>
</dependency>
```

Either notation holds the Anthropic Java SDK at major version 2, the last one before API version `2026-10-21`. Don't loosen the upper bound during the migration if you call Claude models numbered 4.6 or lower, because they don't support `2026-10-21` on Bedrock and requests sending it can fail with a 400 error.